**I assumed Claude Code validates `--permission-prompt-tool` up front and aborts before sending anything if the tool is missing. So a failed run means no request went out, right?**

That assumption is wrong. When the MCP tool you passed to `--permission-prompt-tool` isn't among the connected MCP tools, Claude Code still sends your prompt. The non-interactive run (the mode you get with `claude -p`) fails afterward, on the first tool call. At that point it exits with an error of the form `MCP tool ... (passed via --permission-prompt-tool) not found` and exit code 1. The result is a run that produces no answer even though the request was made.